**Q: A colleague told me Context7 is a niche plugin with maybe a few thousand installs. Does that match the numbers?**

It doesn't. The Context7 plugin's listing in the Claude marketplace showed 417,801 installs, far more than a few thousand. That figure is the count the listing displayed at the time it was recorded. For context on what people were installing: Context7 is the plugin for Upstash's MCP server for up-to-date documentation lookup. It connects to Context7's hosted remote MCP server and pulls version-specific documentation and code examples from source repositories into an LLM's context.